**`mcp-inspector` and its `npx` equivalent**

`mcp-inspector` is the binary that runs the MCP Inspector, including its CLI client, once the package is installed globally. Without a global install, the prefix `npx @modelcontextprotocol/inspector` takes the binary's place and the rest of the command stays the same. These two lines both list the tools of a Model Context Protocol server started with `node build/index.js`:

```bash
mcp-inspector --cli node build/index.js --method tools/list
npx @modelcontextprotocol/inspector --cli node build/index.js --method tools/list
```